**Compaction (Claude API)**

Compaction is the Claude API feature that condenses the earlier turns of a conversation into a summary, which then takes their place. It exists for long multi-turn tasks, where the conversation can eventually outgrow the model's context window and could not otherwise continue. The API writes the summary for you. Producing it takes time, and the ways of triggering compaction, at a token threshold or on demand, differ in whether a user has to wait for it.